**How does authentication work for the Compliance API Activity Feed on Claude Platform on AWS? I can't find which key to generate.**

You don't generate one. On Claude Platform on AWS, a Compliance API key isn't used for the Activity Feed. Every request is signed with your AWS credentials instead.

Permission comes from IAM. The principal whose credentials sign the request needs this action:

```
aws-external-anthropic:ListComplianceActivities
```

That is what you need to read the Activity Feed, including the `anthropic_access` events that Access Transparency records when someone at Anthropic views your data. The Compliance API must also be on for your organization before those events can be read.